**The wrong attachment in a fitness app's planning thread**

Two requests landed in the same thread at a company that builds a workout-coaching app on Claude Fable 5. The designer wanted the instructions behind the model in Anthropic's chat apps, and the product lead wanted Anthropic's safety testing results. A developer sent both people one link, assuming that two names starting with "system" meant the same thing.

They are separate documents. The system prompt is what Claude Fable 5 uses on claude.ai and the Claude apps, and the designer can read it at platform.claude.com/docs/en/release-notes/system-prompts/overview#claude-fable-5.

The system card serves the product lead. It reports safety evaluations and deployment decisions, and it covers both Claude Fable 5 and Claude Mythos 5. Its address is https://www.anthropic.com/claude-fable-5-mythos-5-system-card. The developer's corrected reply needs two links, the prompt for the designer and the card for the product lead.